Snapshot tests for a community radio scheduling tool keep failing at random. They compare raw strings from `claude-opus-5-6` against saved copies, and the only difference is where `guest_name` sits, or whether a tool call lists `slot` before `show`.

Nothing is broken. With structured outputs on Claude Platform, two cases carry no fixed ordering. An optional property in a JSON output, like `guest_name`, can appear in any position with most schemas. The input of a strict tool, meaning a tool defined with `strict: true`, can list its properties in any order at all. Only required properties in JSON outputs follow the order of the schema's `properties`.

The tests should parse both sides and compare the resulting objects key by key, and the scheduling code should read values by key too. Claude 5.5 and earlier models have some differing rules.